A recruiting coordinator checks the Hiring folder every morning for newly approved headcount, then messages each hiring manager to get the intake started. On busy days she forgets, and openings sit idle.

A scheduled task in Claude Cowork can take over the checking. She creates one by typing `/schedule` in the prompt or by opening Scheduled in the Cowork sidebar. For example:

```
/schedule Weekdays at 9am, check Hiring for any new subfolder, run /recruiting-pipeline in each one, and save the intake transcript and finished role spec there.
```

`/recruiting-pipeline` is the Human Resources plugin skill that runs the hiring-manager intake and produces a role specification, and here it would be her customized version. On weekdays at 9am, the task looks for new role folders under Hiring, starts the intake in each, and writes the transcript and finished spec to that role's folder.